**When the Claude Batch API fits, and what its 24-hour window means**

The Claude Batch API processes a set of requests asynchronously within a 24-hour window and suits work that is not time-sensitive, such as nightly evals or data exploration. Batches usually complete well inside that window. The 24 hours are an expiry, however, and not an SLA (service-level agreement). For that reason, any request that is user-facing or bound to a deadline should stay on the synchronous path.